Three conditions apply before code can manage Claude in Slack. The organization has to be on Claude Enterprise, since no other organizations have access. The credential has to be an Enterprise Admin API key, placed in `ANTHROPIC_API_KEY` when running the SDK samples. And the feature is still a beta, identified by the header value `experimental-claude-tag-2026-10-21`. The interface carrying these requirements is the Claude Tag API.